One .NET application can hit an incompatibility after an upgrade that most other users of the same library never notice, even though the major version number did not move. For the C# client of the Claude API, this outcome is within policy. A backward-incompatible change judged unlikely to affect the vast majority of users in practice need not wait for a major version. It may ship in a minor release of the Anthropic C# SDK, distributed on NuGet as `Anthropic`.